**Anthropic let our organization into a beta that only selected organizations get. Same company, so it's active on Claude Models on Google Cloud (Anthropic managed) too, yes?**

Being the same company isn't enough. Setting up Claude Models on Google Cloud (Anthropic managed) creates a new Anthropic organization, separate from the one that was admitted to the beta. When a beta is limited to selected organizations, the new organization needs that same access before you can use the feature there.

Zero Data Retention follows the same pattern. An arrangement that covers a company's existing Anthropic organization does not transfer to the organization created for Google Cloud. Confirm what the new organization actually has before you move any traffic that depends on either one.